Self-hosted Claude Managed Agents, which runs the whole Managed Agents service on your own infrastructure, is the one exception to the product's Zero Data Retention (ZDR) status. Claude Managed Agents (beta) is otherwise not eligible for ZDR, since sessions are stateful resources whose transcripts persist until deleted. The exception holds under Legacy ZDR, and in that arrangement the customer stores the conversation history, sandbox state and outputs.